**Q: My campaign calendar has Instagram posts and newsletter emails. Does canva-creator take stock of images for the emails too?**

No. In the canva-creator skill from Anthropic's small-business plugin, Stage 2, the asset inventory, covers only calendar rows whose `Path` is `Canva (social)`. Email rows skip the stage entirely, since the skill drafts email as plain text.

For each social row, the skill tells Claude to build a manifest that sets what the Canva template needs against what is already available. Claude then shows you the completed slot-by-slot table, with every slot resolved and every image's `asset.id` (the ID Canva returns for an uploaded photo) confirmed. That review is the last stop before the Canva calls that generate designs.